In the Claude API, Compaction has a trigger that can be configured, and it works together with streaming. It is not available unconditionally: Compaction depends on the model being a supported one and on beta headers. Setting it up therefore covers the trigger configuration, the ways it can be triggered, the model choice and the headers.